**Prompt instruction or API parameter: what are my options for making Claude's output shorter?**

Both exist, and they behave differently.

The first is to ask. Tell Claude directly in the prompt to be concise, or, if answers are running longer than you want, ask it to reduce its verbosity.

The second is the Claude API's `max_tokens` parameter, which places a hard limit on the length of the generated response and prevents overly long outputs. Once the response reaches that many tokens, the API cuts it off, possibly partway through a sentence or even a word. Your code might therefore need post-processing to deal with the broken ending.

Either route lowers latency for the same reason: fewer tokens to generate means a faster response.